**Q: My sense is that a time-zone slip in Anthropic's Small Business plugin matters far more in an invite than in a summary. Is that how the plugin sees it?**

That matches the plugin's chain-seams guide. It calls reading a summary at the wrong hour embarrassing, but says the same bug on an outward action, one that reaches beyond the owner's own reading, is not recoverable. Its examples are the `hiring-screener` skill sending interview invitations and the `lead-triage` skill blocking call time. The guide puts the cost this way: "A candidate given the wrong interview hour is a candidate lost, and no apology fixes it." Its rules accordingly tell Claude to print the zone on anything outward-facing.